Andre, a build engineer, has edited the same allowed-domains list three times trying to let a Claude Code session reach `github.com`. Each attempt ends with `this host is served by a built-in integration`.

He can stop editing. This error from the self-hosted Agent Proxy means the proxy refuses that host for this session, and changing the bundle (the set of credentials and allowed domains applied to sessions) doesn't change that. Because the host is `github.com`, his next step is to check the Anthropic-managed git requirements. If sessions still need the host afterward, or if the same error names a different host that sessions can't do without, he contacts his Anthropic account team.